**VSDK_getRawVideo**

VSDK_getRawVideo is Zoom's official Video SDK sample for Windows that captures raw video frames in YUV420 format. It implements `IZoomVideoSDKRawDataPipeDelegate` and overrides `onRawDataFrameReceived()`, where it reads the frame's width and height and its Y, U and V planes. The Zoom plugin for Claude's samples guide notes that it also demonstrates resolution and rotation handling.

```cpp
class VideoCapture : public IZoomVideoSDKRawDataPipeDelegate {
    void onRawDataFrameReceived(YUVRawDataI420* data) override {
        int width = data->GetStreamWidth();
        int height = data->GetStreamHeight();
        char* yBuffer = data->GetYBuffer();
        char* uBuffer = data->GetUBuffer();
        char* vBuffer = data->GetVBuffer();
        // Process frames...
    }
};
```